A `terraform plan` at a veterinary-scheduling company suddenly lists a long run of resources to destroy. The only recent change was a commit that moved an "old" configuration file into an archive repository, since the team was about to stop using the bucket it described.

That file is the setup file for customer-owned storage, the part of Enterprise Frontier Safeguards (EFS, in beta) that keeps a workspace's Sealed Safety Data in a bucket in your own Google Cloud account. The setup file must stay together with its Terraform state. Without the file, Terraform plans to destroy everything still in the state, and `prevent_destroy` no longer stops it.

The team shouldn't apply that plan. They should put the file back alongside its state and keep it there while they retire the bucket. The final step of that process, a targeted `terraform destroy`, removes only Anthropic's grants once the Anthropic account team has confirmed.